Tenants of a C# newsletter-writing platform mostly share one Claude client that uses an API key, while one large customer's jobs run with a token. The helper that makes a copy of the client for that customer blanks the key by hand and re-enters the server address to be safe.

The C# SDK v13 (API version `2026-10-21`) handles this in `WithOptions`, the method that copies a client with a modifier applied to its options. A credential passed in the modifier replaces the client's credential, whichever kind that was. Setting `AuthToken = token` is enough, and the `ApiKey = null` beside it can go.

When the modifier passes no credential, the copy keeps the client's credential, `BaseUrl` and `ExtraHeaders`, even if the modifier returns new `ClientOptions`. Cloud platform clients differ: their releases that depend on v13 ignore an `ApiKey` or `AuthToken` set through `WithOptions`.